**Q: I keep seeing two similar repo names. Am I right that claude-code-action is layered on a separate base action?**

That's right. Claude Code Action, in the GitHub repository `anthropics/claude-code-action`, is built on top of `anthropics/claude-code-base-action`, which is found at https://github.com/anthropics/claude-code-base-action. The names differ only by the word "base", so it helps to keep the direction clear. The base action is the foundation. Claude Code Action is the general-purpose action above it, the one for GitHub pull requests and issues that can answer questions and implement code changes.